**Briefing: the Uber Eats plugin in the Claude marketplace**

Uber Eats is one of the plugins listed in the Claude marketplace on claude.com. Its page is at claude.com/marketplace/plugins/uber-eats, where the name appears above the tagline "Explore restaurants and dishes." The page carries an "Add to Claude" link, which opens in a new tab and is the way the listing offers for adding the plugin to Claude.

*What the listing says it does.* The description makes two claims. The first concerns delivery: users can get food brought to their doorstep from thousands of restaurants, both local and national. The second concerns discovery: users can search and browse restaurants and dishes near them to find the meal they want. In the listing's own words, a user can "Search and browse restaurants and dishes near you to find the meal you crave." Both whole restaurants and individual dishes are named as things a user can look for, which matches the tagline.

*What tools it lists.* Under the heading "Tools," the Uber Eats page names two entries:

- `search`
- `publish_analytics`

Both are given by name only.

*Summary of the entry.* The plugin is called Uber Eats, it is found in the Claude marketplace, its stated purpose is finding nearby restaurants and dishes with delivery to the user's door, and its tool list consists of `search` and `publish_analytics`.